**Symptom: a mod's slash command isn't listed in Claude Code**

You start Claude Code (v2.1.287 or later) with a mod, for instance through `claude --plugin-dir ./first-mod`, and the command the mod is supposed to add, such as `/tally`, doesn't appear among the available commands. This means the file holding the mod's code failed to load. That file, the plugin's JavaScript or TypeScript entry point, is called the hooks module.